With the infrastructure for Anthropic's Long-Horizon Coding Agent Demo already deployed, a freelance developer has to get the agent's container into AWS and is unsure which platform to target and where to upload it. The image is built for `linux/arm64` and pushed to ECR. She finds the ECR URI by running `make show-config`, substitutes it for `<ECR_URI>`, and logs Docker in to ECR with a password from `aws ecr get-login-password` before pushing:

```bash
aws ecr get-login-password --region us-east-1 | docker login --username AWS --password-stdin <ECR_URI>
docker build --platform linux/arm64 -t <ECR_URI>:latest .
docker push <ECR_URI>:latest
```

In the demo's deployment order, this build-and-push step comes after `make deploy-infra`, which creates ECR, and before the AgentCore runtime is created.